**Finding out which container a Skill ran in**

*After a Claude Messages API call with Agent Skills, how do I tell which environment it used and when that environment goes away?*

Look at the `container` object on the response. Skills run in a code execution environment, the container, and the response object describing it has two values you need. `id` identifies the container, and `expires_at` is its expiry timestamp. With the Python SDK you read the identifier as `response.container.id`. Keep that ID if you plan to send follow-up messages, because specifying it in the `container` parameter of a later request reuses the same container. The same ID is what you send back when resuming a long operation that stopped with `pause_turn`.